Every week Amara, who leads a mobile app team at a travel company, does several of the same management chores from scratch. She has used AI for one-off help, but nothing carries over to the next week, and she wants to know where to learn a more lasting approach.

The webinar "AI as an Engineering Leadership Multiplier", listed on claude.com for Oct 8, 2026, 12:00 to 1:00 PM PT, names this among the things attendees will learn. The topic is identifying recurring leadership tasks that can be turned into repeatable AI-assisted workflows, which the listing describes as ones that "compound over time." The starting step it names is identification: a leader picks out which tasks recur and can be made repeatable with AI's help. The featured speaker is Sudheer Anne of Stripe.